Luis, an accounts payable clerk, matches supplier invoices against purchase records using a lookup rule keyed on line descriptions. This month the Claude charges fail to match: the words "Standard" and "Premium" are gone, and an unfamiliar description appears in their place. He suspects a billing error.

The change is expected. Anthropic is retiring the Standard and Premium seat types on Claude Enterprise and converting both into a single Claude Enterprise seat, with usage billed at API sticker price. After an organization is migrated, its billing line items carry the new seat type name, "Claude Enterprise".

Luis updates his rule to look for that name. He can also ask an admin to open Organization settings → Billing and confirm that the number of Claude Enterprise seats matches what the company expects, a check that Anthropic recommends after the seats are converted.